In Claude Enterprise, the Admin API handles two things from code: the organization's members and its groups. Anthropic's documentation describes this use under the heading User management. A group connects members to custom roles and belongs to the parent organization, the level that holds a company's linked Claude organizations. The credential is an Enterprise Admin API key, which manages the organization only through the APIs that its scopes cover.